**Q: If `hasUserConfig` is missing from a plugin's entry in `claude plugin list --json`, that means it has no options to configure, correct? And is there a flag for plugins my company mandates?**

Not necessarily. `hasUserConfig` is present and `true` when two things hold: the plugin loaded, and its manifest declares `userConfig` options. A plugin that failed to load lacks the field whatever its manifest declares, so look at `errors` before concluding that it has no options. The field also requires Claude Code v2.1.285 or later.

For mandated plugins, look for `requiredByOrganization`. It is present and `true` for a plugin synced from claude.ai that your organization requires, and it needs Claude Code v2.1.335 or later.